**Our self-hosted Claude Managed Agents database has grown to around 40 GB since the last upgrade. Does last time's Helm command still fit?**

It needs one more flag. Once the database is larger than a few gigabytes, add `--timeout 30m` so that Helm waits for the migration, which the new release performs before starting your server. On Kubernetes, run this from the top directory of the new release's archive:

```bash
helm upgrade cma-server kubernetes/server/chart --namespace cma-server -f cma-server-values.yaml --wait --timeout 30m
```

Check first that `pg_stat_activity` shows no long-running query or transaction, as either can block the migration.

Autoscaling is the exception to watch for. If you use it, the usual `helm upgrade` leaves the servers you stopped for the maintenance window stopped. Follow the two steps for autoscaled servers to start them.